Yuki, a product designer, publishes an artifact for each screen of a prototype and wants her local Claude Code session to watch them all. The prototype has 18 screens. Because she remembered a ceiling of 10, she had been splitting the work across two sessions.

One session is enough on a newer version. Claude Code 2.1.299, released October 14, 2026, improved artifact watching so that a local session can watch up to 25 published artifacts at once, up from 10.

All 18 of Yuki's artifacts fit within the limit, with room for seven more. The figure is for a local session and counts artifacts watched at the same time. If she isn't sure which limit applies to her installation, `claude --version` shows whether she has 2.1.299 or later.